A site reliability engineer lets Claude inspect logs on his workstation, and some of those files have grown enormous. He needs his tool to behave sensibly when the biggest one is requested.

The security reference of the `build-mcpb` skill, in Anthropic's `mcp-server-dev` plugin, warns developers of local MCP servers to expect a request for something like a 4GB log file, and says to cap everything. Its example returns a notice of the file's size plus only the first `MAX_BYTES` bytes:

```typescript
const MAX_BYTES = 1_000_000;
const buf = await readFile(path);
if (buf.length > MAX_BYTES) {
  return {
    content: [{
      type: "text",
      text: `File is ${buf.length} bytes — too large. Showing first ${MAX_BYTES}:\n\n`
            + buf.subarray(0, MAX_BYTES).toString("utf8"),
    }],
  };
}
```

The same treatment applies beyond file reads: cap the entry count in directory listings, cap the matches in search results, and limit anything else that is unbounded.